claude-science-feedback@anthropic.com is the email address for feedback about Claude Science, such as a need for more compute than your computer's limits allow. Anthropic uses Claude to summarize what you send and shares that feedback within Anthropic. Anthropic may also use it to improve its products and safety models. Don't send passwords, keys, patient data, or unpublished results to this address.